**How many useful answers per second?**

Ingrid, a product lead, asks how many lookups per second the team's product-catalog MCP server can actually serve. Her developer quotes a large number, but part of that traffic ended in failure.

An MCP Inspector load test, which calls a tool repeatedly and concurrently, reports two rates in its summary. `throughput` counts every completed call per second, whether it succeeded or failed. `okThroughput` counts only the successful calls per second, and that figure answers Ingrid's question.

```json
{ "requests": 41210, "ok": 41187, "throughput": 1373.12, "okThroughput": 1372.35 }
```

The two figures in this excerpt are close because only 23 of 41,210 calls failed. In a run with many failures, `okThroughput` sits well below `throughput`. On the command line, the developer gets both fields by adding `--load` to a `--method tools/call` run.